**`Bun.serve` settings in the `webhook.ts` channel**

`Bun.serve` runs the HTTP listener in `webhook.ts`, a TypeScript sample of a Claude Code channel (an MCP server that pushes external events into a session). It listens on port `8788` at hostname `127.0.0.1`. The option `idleTimeout: 0` stops the server from closing server-sent events (SSE) streams that sit idle. Channels are a research preview, and organizations on Team or Enterprise must explicitly enable them.

```ts
Bun.serve({
  port: 8788,
  hostname: '127.0.0.1',
  idleTimeout: 0,  // don't close idle SSE streams
  async fetch(req) {
    // request handling
  },
})
```